**`client.user_profiles.create` (Anthropic Python SDK)**

`client.user_profiles.create` makes a user profile, the record in your organization that stands for a customer in Claude Platform's Linked billing beta. It takes the customer's `name`, and it takes your own customer ID as `reference_id` inside `external_user_details`. The response holds the profile's `id`, a value such as `uprof_01HV9Z`, read as `profile.id`.

```python
client = anthropic.Anthropic()

profile = client.user_profiles.create(
    name="Example Customer Inc.",
    external_user_details={"reference_id": "cust_2abc3def"},
)

print(profile.id)
```